# Acceptance tests for an EFS request router

These cases describe the expected behavior of a service that forwards Claude API requests on a platform offering Enterprise Frontier Safeguards (EFS). "Profile header" means `anthropic-user-profile-id`, which holds the customer's user profile ID. ZDR is zero data retention.

**Routing and attribution**

| Case | Given a request for | Expected route | Profile header |
| --- | --- | --- | --- |
| R1 | A customer whose bucket the platform holds | Workspace with EFS on | Customer's ID |
| R2 | A customer who holds their own bucket | That customer's linked workspace | Customer's ID |
| R3 | A customer who gets ZDR instead of EFS | Workspace for ZDR traffic | Customer's ID |
| R4 | A customer with neither EFS nor ZDR | Workspace without EFS | Customer's ID |
| R5 | The platform's own use | Internal organization | None |

**Content**

- C1: Protected health information is never sent to a workspace with EFS on.
- C2: Setup verification requests for a platform-held bucket follow route R1, carry the customer's user profile ID, and contain only harmless text. The test fails if the content isn't harmless, because Anthropic attributes those requests to the customer.

**Logging**

- L1: For each response with a `msg_...` message ID, the log holds an entry pairing that message ID with the user profile ID that was sent.
- L2: Given a logged message ID, an operator can look up its user profile ID. This lookup can help trace a Safety Case or an Access Transparency record to a customer.

**A regression to guard against**

An internal tool that reuses the customer code path could attach a user profile ID to the platform's own requests. Case R5 catches this, since it expects both the internal organization and an absent header.